**`allowRead` in Claude Code sandbox settings**

`allowRead`, under `sandbox.filesystem` in Claude Code settings, re-allows paths that something else denies. The denial can come from a managed `denyRead` entry or from the list of credentials hidden by default. Its entries do nothing beyond lifting such denials. In this example, the home directory is denied and `~/projects` is re-allowed:

```json
{
  "sandbox": {
    "filesystem": {
      "allowManagedReadPathsOnly": true,
      "denyRead": ["~/"],
      "allowRead": ["~/projects"]
    }
  }
}
```